`messages.batches.create()` handles the removed sampling parameters differently from the direct Messages methods in the `anthropic` Python SDK 1.x. Its per-request `params` TypedDict dropped `temperature`, `top_p` and `top_k`, so a type checker flags those keys. At runtime the SDK passes them along. Whether the Claude API accepts them then depends on the model under API version `2023-06-01`, and version `2026-10-21` rejects them for every model.

```python
params = {
    "model": "claude-sonnet-4-6",
    "max_tokens": 256,
    "messages": [{"role": "user", "content": "Why is the sky blue?"}],
    "temperature": 0.2,  # absent from the TypedDict, still forwarded
}
```